Lena by Extuitive, a Claude marketplace plugin for Meta advertisers, includes a feature set its listing calls "Creative intelligence." It indexes every image and video in the user's library, both those that were uploaded and those already running in the user's ad accounts. Users then have three ways to find material: searching by what a creative shows or says, finding look-alikes of a winner, or filtering by visual tags.